Identity, SSO and SCIM in a Claude Enterprise tenant are centralized in one place for all workload organizations, which are known as linked organizations. That place has no workloads, Claude API keys or Admin API keys of its own, and Claude Console (`platform.claude.com`) does not list it. It is the tenant's parent organization. For the Compliance API, the practical consequence is to use claude.ai **Organization settings**, not Claude Console, when creating a Compliance Access Key.